Before a PDF on disk can travel inside a Claude Messages API request as a base64 document, its contents have to become a text string. In Python that takes three steps: read the file as binary, encode the bytes as base64, and decode the result as UTF-8. The standard library's `base64` module does the encoding.

```python
import base64

with open("./documents/cvna_2021_annual_report.pdf", "rb") as pdf_file:
    binary_data = pdf_file.read()
    base_64_encoded_data = base64.b64encode(binary_data)
    base64_string = base_64_encoded_data.decode("utf-8")
```

Once computed, the string can be reused across several requests that ask Claude different questions about the same PDF.